# How to prepare a GKE cluster for Claude Managed Agents sandboxes

These steps ready a Google Kubernetes Engine (GKE) cluster for the `cma-sandboxes` Helm chart, which installs the self-hosted sandboxes of Claude Managed Agents.

**1. Turn on the Agent Sandbox add-on.** On GKE, the controller that creates sandbox pods comes as an add-on:

```sh
gcloud beta container clusters update CLUSTER --enable-agent-sandbox
```

Depending on the GKE version, the add-on serves `v1alpha1`, `v1beta1` or both. The chart asks the cluster which it serves.

**2. Provide gVisor nodes.** Add a GKE Sandbox node pool with `--sandbox type=gvisor`. Autopilot provisions this pool for you.

**3. Confirm that NetworkPolicy is enforced.** Dataplane V2 does this, and Autopilot has it. A Standard cluster may use Calico. The chart's optional hostname egress mode needs Dataplane V2.

**4. Record the DNS setup in the chart's settings file.** A cluster on Cloud DNS for GKE, which is the Autopilot default, takes `gke.dns: cloudDns`. A Standard cluster on kube-dns with NodeLocal DNSCache takes `gke.dns: nodeLocalCache`. New clusters run NodeLocal DNSCache by default from 1.34.1-gke.3720000.

**5. Plan for upgrades.** Google upgrades the add-on along with the cluster, so run the `preflight` checks after every cluster upgrade. They read the template as the cluster stores it and create a sandbox as a dry run, so a check fails when a schema or an admission policy has changed.